A wine importer's developer compares two ways to let Claude read vineyard price lists: running browsers himself or renting them from a service. He assumes the company's list of permitted outbound hosts comes along either way.

It doesn't. When the beta browser toolset in Claude's Python or TypeScript SDK works with a hosted browser, egress (the browser's outbound connections) and host isolation are under the provider's control. His own egress policy has no effect there. The one check he keeps on the browser's requests is the request hook in the driver, the code that operates the browser. Before choosing, he should find out what the browser's network can reach.

He should also ask whether sessions are recorded. A recording is an additional copy of everything Claude saw and typed, and the provider's retention terms govern it.